**Scope of the end-customer ZDR eligibility check**

The eligibility check for end-customer zero data retention (ZDR) on Claude Platform covers only certain models. End customers are the customers that your company serves with Claude, and the check determines which of them may get ZDR. For any model that the check covers, its result decides the retention setting: an end customer who isn't eligible must be served with standard data retention.